Keep a freshly created workspace idle while its configuration is unfinished. Between creating it and saving the card, the storage selections and any key of your own, no requests should go to it. The hold applies to workspaces made for the beta Enterprise Frontier Safeguards on Claude Models on Google Cloud (Anthropic managed), and it lasts until the stage named Check your setup, which begins with test requests.